**Q: Do I have to hand-write the manifest and zip everything up myself to make a `.mcpb` file for Claude Desktop?**

No, the MCPB CLI handles both jobs. MCPB stands for MCP Bundle, a zip archive containing a local MCP server and a `manifest.json`. Install the CLI with npm:

```bash
npm install -g @anthropic-ai/mcpb
```

Once your stdio MCP server is written, generate the manifest:

```bash
mcpb init
```

Then pack the bundle into a `.mcpb` file:

```bash
mcpb pack
```

The package you install is named `@anthropic-ai/mcpb`, and the command you run is `mcpb`. The CLI doesn't replace writing the server, which you build with the MCP SDK. Double-click the packed file to install it in Claude Desktop.